**`preprocess:` in `fetch-reference.js`**

`preprocess:` is the option in `fetch-reference.js`, the reference-data loader of the fraud-detection skill in Anthropic's anthropics/healthcare repository, for a `zip` download that is fixed-width or otherwise not CSV. The function `preprocess(dir)` runs first, for example `fixedWidthToCsv()`, and writes a clean CSV with a header. `ingest:` then reads that CSV normally. The `aoc` table, fixed-width with no delimiter, is loaded this way and afterwards read with plain `read_csv`:

```
preprocess: fixedWidthToCsv(…)   →   aoc.csv
```